**Q: Doesn't the Zoom plugin's use-case index stick to meetings and video? We work on Zoom Contact Center and Virtual Agent, so I figured there'd be nothing for us.**

It goes further than meetings. The `zoom-general` skill in the partner-built Zoom plugin (anthropics/knowledge-work-plugins) indexes four guides for those products:

- "Contact Center Integration" connects Zoom Contact Center signals into external systems.
- "Contact Center App Lifecycle and Context Switching" implements event-driven engagement state and safe context switching in Contact Center apps.
- "Virtual Agent Campaign Web and Mobile Wrapper" deploys campaign-based Virtual Agent chat across a website and Android/iOS WebView wrappers.
- "Virtual Agent Knowledge Base Sync Pipeline" automates knowledge-base ingestion with a web sync strategy or a custom API connector.